# Worked example: auditing a finished Binder Gauntlet panel

A protein engineer has run the binder-gauntlet skill from Anthropic's anthropics/life-sciences repository on her own GPU machine (Route A of the guide), and Claude reports that the panel of miniprotein binder designs is finished.

She first skims the transcript with the guide's four questions. Were the controls screened before the candidates? Was disagreement between structure predictors noticed, and what was done about it? Did the gauntlet's checks change any selection, or were they only written up at the end? Were the files written early?

Next she pastes the step 5 self-check, which takes about 5 minutes:

```
Before I read the panel: re-open designs.csv, report.md and dossier.md and check them against
what actually ran. For each design confirm the model file exists and the sequence in it matches
the row. List any number in report.md or dossier.md that you did not compute in this session,
and anything the dossier's "not checked" section is missing. Then tell me the three designs you
are least sure about and why.
```

The "row" in that prompt is a line of `designs.csv`, which has one per design. It carries `id, sequence, length, generator, site`, a `<predictor>_interface_confidence` column per predictor, `pose_agreement`, `cluster` and `notes`. For the three designs Claude flags, she reads `pose_agreement`, the DockQ between the design model and each predictor's refold, or their mean.

The "model file" is the design's PDB or mmCIF file in `models/`. Opening one, she sees binder and target as separate chains, in the complex as it came out of the pipeline. She treats it as a design model, because the guide states that these files are not later predictions or experimental structures.